**Limiting internet access from the cloud environment**

*"Unified Claude, Team plan. How do I control what sites Claude's code can reach?"*

Use the **Allow network egress** setting in Organization settings > Capabilities > Code execution. It governs which internet destinations code can reach when it runs in the cloud environment, the Anthropic-managed virtual machine that a chat in the unified Claude experience uses for tasks involving code or files.

There are four options:

- off
- package managers only
- a custom list of domains
- all domains

If tasks only need to install libraries, package managers only fits. If code must reach a few particular sites, enter them as a custom list of domains.